A meal-kit company's cleanup script stops a bulk Claude job that rewrites ingredient labels, then checks once whether the job is over. The check always says no, and the script exits with an error.

The job runs on the Message Batches API, which processes groups of Messages requests asynchronously. Canceling a batch there does not finish instantly. Right after the cancel call, `processing_status` is `canceling`, and only later does it become `ended`. The fix is to wait with the same polling loop used for normal completion. In the Python SDK:

```python
import time
import anthropic

client = anthropic.Anthropic()
MESSAGE_BATCH_ID = "msgbatch_01HkcTjaV5uDC8jWR4ZsDV8d"

client.messages.batches.cancel(MESSAGE_BATCH_ID)

while True:
    message_batch = client.messages.batches.retrieve(MESSAGE_BATCH_ID)
    if message_batch.processing_status == "ended":
        break
    time.sleep(60)
```

When the loop breaks, the cancellation has been finalized.